**Elicitation in cloud sessions on the Claude mobile apps**

Cloud sessions in the Code tab of the Claude mobile apps show Model Context Protocol (MCP) elicitation requests (forms and links, specification version 2026-07-28) to the session owner with the session open, if it runs on infrastructure that Anthropic manages. The form and time limits for Claude Code on the web apply. A server shouldn't expect `accept` for a form with a `date`, `date-time`, or multi-select field, and should plan for `decline`, `cancel`, or no second call. In the Android app, a cloud session doesn't always show a form or link, so test at claude.ai/code.